A managed identity's Object (principal) ID is the GUID to write down once the identity is attached to an Azure resource, because the Anthropic federation rule that grants Claude API access matches on it. Attach the identity in the Azure portal by opening the resource, going to **Identity**, and either turning on **System assigned** or adding a user-assigned identity. The GUID is on the resource's **Identity** page. For a user-assigned identity, read it from the **Overview** page of the managed identity resource.